At a surveying firm, the last step of a Python hiring workflow still reads "TODO: someone emails the office admin about Claude access". The goal is one function that invites the surveyor with the `managed` role, places them in a group, and logs the result.

The Admin API's create-invite call does this for a Claude Enterprise organization, and the Python SDK exposes it as `client.organization.invites.create`:

```python
client = anthropic.Anthropic()

invite = client.organization.invites.create(
    email="newhire@example.com",
    role="managed",
    rbac_group_ids=["rbac_group_01UvWxYzAbCdEfGhIjKlMn"],
)

print(invite.id, invite.status, invite.expires_at)
```

The call sends the invitation email itself, so the workflow needs no mailer. The group is assigned once the surveyor accepts. The Enterprise Admin API key must carry both `write:members` and `write:rbac_groups`, since the `managed` role and the group list each require the second scope. Organizations with automatic JIT or SCIM provisioning cannot create invites this way.